**Did adding prompt caching shorten the call?**

Answering the speed half of that question on the Claude API doesn't take a full evaluation run. Caching, like a reduced prompt or a setting applied per call, shows its latency effect on one shape of request, and timing that shape with a probe is the least expensive way to observe it. The quality half stays open, since seconds reveal nothing about whether answers held up. Only after the project's eval confirms quality does the probed change count as a win.